`schedule.upcoming_runs_at` on a Claude Managed Agents deployment (beta API) is an array of up to 5 timestamps for upcoming cron occurrences. It is non-empty for active deployments and also for paused ones, where it reflects what the schedule would do if unpaused. Once the deployment is archived and `archived_at` is set, the array is empty. Each fire is offset by a small per-schedule jitter, so a run begins at or shortly after the time listed.

```json
"upcoming_runs_at": ["2026-03-17T16:00:00Z", "2026-03-18T16:00:00Z"]
```